**Q: I administer a mix of Debian, Fedora and Alpine boxes, plus a few on RHEL. I prefer system package managers over piping a script into bash. Is that possible with Claude Code?**

Yes. Claude Code can be installed with apt, dnf, or apk on Debian, Fedora, RHEL, and Alpine, which covers all four distributions in your fleet.

These package managers are an additional route alongside the native installer, Homebrew, and WinGet. The native install remains the recommended method. Two of your distributions have listed minimum versions for Claude Code: Debian must be version 10 or later, and Alpine Linux must be 3.19 or later. Once installation completes, open a terminal in a project and run `claude` to start a session.